**Operations in the Claude API's beta Vaults API**

The beta Vaults API in the Claude API offers the same six operations for vaults and for the credentials inside them: create, list, retrieve, update, delete and archive. Vaults have those six and no others. Credentials have one more, the validation of an MCP OAuth credential, which has this endpoint:

```
POST /v1/vaults/{vault_id}/credentials/{credential_id}/mcp_oauth_validate
```